In bad actor mode, the batch mode of the Claude for Manufacturing plugin's breakdown-diagnosis skill, assets are ranked by total downtime minutes and by failure frequency. The skill reads the pattern "High minutes, low frequency" as the mark of one or two catastrophic failures. According to the skill, such an asset points at a major component, a rebuild, or a spare that should be on the shelf.